# Four mistaken assumptions about appearance keys in Claude Desktop on 3P

**"The banner's colors will follow the theme."** In Claude Desktop on 3P (third-party mode), the `banner` key applies `backgroundColor` and `textColor` exactly as configured, with no theme adaptation. Both are six-digit hex values (#RRGGBB), defaulting to #F5F5F5 and #000000. `text` is one line of 200 characters at most, truncated on overflow, and becomes a link when the optional HTTPS `linkUrl` is set.

```json
{
  "banner": {
    "enabled": true,
    "text": "Questions about Claude? Visit the help page.",
    "backgroundColor": "#1F3A5F",
    "textColor": "#FFFFFF",
    "linkUrl": "https://intranet.example.com/help"
  }
}
```

**"No `cost` field means the session was free."** The program behind `sessionStatusLine`, which supplies the line above the message box, reads one JSON line on standard input with `session_id`, `model` (`id` and `display_name`) and `cost` (`total_cost_usd`). Fields without a value are omitted, so a missing `cost` means no estimate, not 0. The figure is only the session's estimated cost in USD, held while `inferenceModelPricingEnabled` is on, and it is meant for display only. None of these values should be used to build a file path.

**"A group's status line `command` replaces the organization's everywhere."** In the Admin Console, a group that sets only `command` keeps the per-system programs in the organization's `platformOverrides`. Devices on those systems run the organization's programs until the group also sets that system's `command`.

**"An MDM profile with only an announcement has no side effects."** A profile holding `organizationAnnouncement` alone, or with app-behavior keys only, does keep other settings, and it wins over the console's message. However, all devices should be updated first, and a first profile blocks WSL (see `disableWslSessions`). Over a Setup configuration, Code's shell on macOS and Linux also goes offline until Setup sets `allowedEgressHosts`.